**Lab: scope one secret along three dimensions**

In this exercise you store a Notion key in a Claude Managed Agents (beta) vault using the Python SDK. `client` is your SDK client and `vault` is an existing vault. An `environment_variable` credential appears in the sandbox as a placeholder that is swapped for the real secret at egress.

```python
env_credential = client.beta.vaults.credentials.create(
    vault_id=vault.id,
    display_name="Notion API key for sandbox",
    auth={
        "type": "environment_variable",
        "secret_name": "NOTION_API_KEY",
        "secret_value": "ntn_your-secret-here",
        "networking": {
            "type": "limited",
            "allowed_hosts": ["api.notion.com"],
        },
        "injection_location": {"header": True},
    },
)
if env_credential.auth.type == "environment_variable":
    location = env_credential.auth.injection_location
    print(location.header, location.body)  # True False
```

**Observe the output.** You supplied one field, yet the response reports resolved values for both.

**Identify the dimensions.**

1. *Destination.* `networking.allowed_hosts` restricts substitution to requests bound for `api.notion.com`.
2. *Position.* `injection_location`, a sibling of `networking` that works independently of it, restricts substitution to header values. Most services take API keys from a header, while bodies are often assembled from material the agent is working on, so the body is the wider exposure. In Java and PHP the field is `injectionLocation`; in C# and Go it is `InjectionLocation`.
3. *Permission.* This one lives in the key itself. The agent can perform every action the key permits, so issue a key limited to what the task needs.

**Notice what wasn't checked.** The call accepts the sample `secret_value` even though it isn't a real key, because credentials are stored as provided. The problem would surface only at session runtime, as an emitted authentication or downstream error that leaves the session running.